# Porting guide: the same Bedrock call in TypeScript and Python

A team has a Node.js prototype that talks to Claude in Amazon Bedrock, the Messages API served on the `bedrock-mantle` endpoint. They want an equivalent in Python. Both Anthropic SDKs name the client class `AnthropicBedrockMantle`, but it is installed and imported differently.

TypeScript gets it from a dedicated package, installed with `npm install @anthropic-ai/bedrock-sdk`:

```typescript
import { AnthropicBedrockMantle } from "@anthropic-ai/bedrock-sdk";

const client = new AnthropicBedrockMantle({ awsRegion: "us-east-1" });

const message = await client.messages.create({
  model: "anthropic.claude-opus-5-5",
  max_tokens: 1024,
  messages: [{ role: "user", content: "Hello, Claude" }]
});
```

Python installs Bedrock support with `pip install -U "anthropic[bedrock]"`, and the class is imported from `anthropic` itself:

```python
from anthropic import AnthropicBedrockMantle

client = AnthropicBedrockMantle(aws_region="us-east-1")

message = client.messages.create(
    model="anthropic.claude-opus-5-5",
    max_tokens=1024,
    messages=[{"role": "user", "content": "Hello, Claude"}],
)

print(next(block.text for block in message.content if block.type == "text"))
```

What changes in the port:

- The region option goes from `awsRegion` inside an object to the keyword argument `aws_region`.
- The request fields move from one object into keyword arguments.
- The TypeScript call is awaited, and this Python call is not.

What stays the same is the method, `client.messages.create`, along with the field names `model`, `max_tokens`, and `messages`, and the model ID `anthropic.claude-opus-5-5`.

Should the team port again, C# installs with `dotnet add package Anthropic.Bedrock` and Go with `go get github.com/anthropics/anthropic-sdk-go/v2/bedrock`. Those two languages name their clients differently.